**Where to look up API rate limits**

A developer who wants to see the rate limits on the Anthropic API can find them in the console. As of the July 2024 Claude Cookbook "Retrieval augmented generation" guide, a reference answer in its evaluation set pointed to a dedicated tab for the purpose: open Anthropic's Developer Console and select the Rate Limits tab.